A live scoreboard changes quickly, so a cached copy of it may be out of date by the time Claude reads it. The Claude API's server-side web fetch tool, which retrieves page content, has a fetch cache that can be bypassed for pages like this one, or when the user asks for fresh content. Those are the only two reasons to bypass it. The setting that does so is `use_cache: false`, accepted by `web_fetch_20260309` and later versions.